A principal investigator is shown excellent confidence scores for a set of binders made with BindCraft and then checked with AlphaFold2-multimer. She asks whether the check is a real second opinion. According to the binder-gauntlet step catalogue in Anthropic's `anthropics/life-sciences` repository, it is not. A generator that optimises each design against a structure predictor makes that predictor part of the objective. The catalogue gives three examples: BindCraft does this with AlphaFold2-multimer, the ESM cookbook recipe does it with ESMFold2, and mosaic does it with Boltz-2. The paired predictor should not be counted as an independent check on that generator's designs. A different predictor should be held back for step 6, the final pass on the selected designs. For the BindCraft set, she asks her group to reserve a predictor other than AlphaFold2-multimer for that pass.